**Text that the API adds and its effect on Inference hooks matching rules**

API-added text is short text that the API can insert for Claude into a transcript. Two examples are a header in a tool result and a prefix on every line of late output from an async tool (one whose output arrives after the conversation has moved on from the call). For an AI security server handling Inference hooks in a Claude Enterprise organization, these insertions can defeat rules that depend on a line's start or that span lines. Match inside a line where possible.